**Decision guide: matching a website need to a Webflow capability**

Webflow is a platform for building, managing, and optimizing websites, and it is offered on the Claude Marketplace. The cases below pair a need with the capability that addresses it. The benefits are those claimed in Webflow's marketplace listing.

**If new web experiences take too long to ship,** look at two things used together. One is Webflow's set of flexible visual development tools. The other is its MCP server, through which Claude works directly in your Webflow site. The listing says this combination helps teams launch website experiences faster.

**If there is a large volume of content to maintain,** consider managing it with Claude. Content in the CMS (content management system) can be created, edited, and published in bulk, and that work extends across locales, meaning the site's regional versions.

**If visitors arrive but too few become leads,** the relevant features are Webflow's built-in analytics, its conversion optimization, and its Answer Engine Optimization (AEO) visibility. By the listing's account, they show which pages need fixing so that more visitors turn into leads.

**If one of these fits and you want to buy,** start by asking whether your organization has an existing Anthropic commitment. When it does, the commitment can be applied to Webflow, which is available to purchase through the Claude Marketplace. For help choosing how to proceed, the listing directs organizations to make contact and find the path that suits them.